Fatima is writing a Go function that Claude for Desktop should call to check storm warnings for a trucking dispatcher. The function needs a US state, and she wants to spell out that this means a short code like CA rather than a full name.

With the Go SDK for the Model Context Protocol (MCP), a tool is a function the LLM can call with user approval. The MCP weather server in Go defines a tool's input as a struct. Each field carries a `json` tag giving the parameter name and a `jsonschema` tag giving its description. The alerts input looks like this:

```go
type AlertsInput struct {
	State string `json:"state" jsonschema:"Two-letter US state code (e.g. CA, NY)"`
}
```

Here the parameter is named `state`, its Go type is `string`, and the description states the expected format with examples, which is the hint Fatima wanted to record.